**Q: If an application has to be HIPAA ready, is Claude's ordinary messaging endpoint off the table? I had it in my head that it didn't qualify.**

It qualifies. The Claude Messages API, which gives direct prompting access to Claude models, has a HIPAA status of "Eligible", and the applicable endpoint is `/v1/messages`. A developer whose application needs HIPAA readiness can therefore build on it.

Keep this status apart from the API's other data handling status, zero data retention. The Messages API is eligible for that too, for standard calls that generate Claude responses, but with restrictions that apply to a group of models called Covered Models. The HIPAA status is stated as plain "Eligible", with no further details given.